A roofing contractor named Luis wants help with the text-message bot in his GoHighLevel account. Most of his week, though, goes to invoices, open deals and the crew's calendar. He wonders whether a plugin named after AI agents can reach any of that.

According to its listing in the Claude plugin marketplace, MakeBox's AI Agents for GoHighLevel plugin is wider than its name: "You get all MakeBox tools for GoHighLevel, not only AI agents". The listing counts more than 700 actions for contacts, conversations, calendars, deals, workflows, invoices, emails, social posts and more.

For Luis, invoices, deals and calendars are all named in that list. The plugin's skill for this work is `more-gohighlevel-tools`, which reads or changes any part of GoHighLevel other than AI agents and shows everything MakeBox can do there.